Say you replaced a credential in a vault last week, and today you restore a self-hosted Claude Managed Agents backup that is two weeks old. The old value is in the restored database, available to the server as soon as it starts. The same is true of any vault credential you removed after the backup. The remedy is to revoke those earlier credentials at the service that issued them.